At a small marketing agency, an account manager has three clients asking for different on-site prompts in the same week. A software company wants to collect contact details from prospects, a candle shop wants a prize wheel and a coupon, and a food blogger wants more email subscribers. She wonders whether one tool can handle all of them. The listing for Popups Design & Copy - Automations.app, a plugin in the Claude marketplace, names five popup types it designs: lead capture, newsletter, discount, exit-intent (shown as a visitor is about to leave) and spin-the-wheel. The listing also says the plugin is meant for creators, agencies, ecommerce, SaaS and any industry. Her requests map onto lead capture for the software firm, discount and spin-the-wheel for the candle shop, and newsletter for the blogger.